When a heating technician taps "arrived on site", a field-service app rewrites Claude's instructions and adds a parts-lookup tool. On long jobs it also cuts the oldest messages to save space. Both habits break on Claude Fable 5.2, where a `thinking` block stays valid only while the `system` prompt, `tools` and messages before it are unchanged. Returning a block after such an edit gets a 400 error.

Each habit has a replacement on Claude Platform. For new instructions or tools, the app sends a mid-conversation system message, a `role: "system"` message appended to the conversation, after checking that its platform offers these messages. For shrinking a long job, it uses server-side compaction or context editing in place of its own trimming. With these features the app's own history stays append-only, and Claude Fable 5.2's thinking blocks remain valid.